**Permission rules for workflow subagents**

Your permission rules apply to the subagents that a Claude Code dynamic workflow spawns. A dynamic workflow is a script that orchestrates dozens to hundreds of these worker agents per run, and their tool use is checked against the same rules you have configured. To avoid prompts during a long run, add the tools the agents need to your allow rules before you start the workflow.